The `status[]` filter set to `pending` narrows `GET /v1/organizations/spend_limit_increase_requests` to requests awaiting admin action, which forms a review queue for a Claude Enterprise organization. Such requests normally include a live `spend_summary` with the requester's effective spend limit (the one that applies to them) and period-to-date spend. The field might be `null` if it could not be computed. This Spend Limits API call needs an Enterprise Admin API key with `read:spend_limits`. In the Python SDK:

```python
import anthropic

client = anthropic.Anthropic()

increase_requests = client.beta.organization.spend_limits.increase_requests.list(
    status=["pending"], limit=50
)
```